Picture an organization admin who creates a key in Claude Console on Monday, while the Compliance API is not yet enabled, and sees the Compliance API enabled for the organization on Tuesday. Monday's key lacks `read:compliance_activities`, since the scope is attached only to keys created while the Compliance API is enabled. For Activity Feed access, the admin creates a new Console Admin API key after enablement, and that key carries the scope.